**Q: Once my Linux Zoom Video SDK bot has joined, what keeps `main()` from exiting, and how should it shut down when I'm done?**

The Zoom plugin's Linux bot example, from anthropics/knowledge-work-plugins, stays alive with a simple loop that sleeps 100 milliseconds on each pass for as long as a `running` flag is true. When the loop ends, it cleans up in three calls. It leaves the session with `sdk->leaveSession(false)`, then calls `sdk->cleanup()`, and finally destroys the SDK object with `DestroyZoomVideoSDKObj()`. Here `sdk` is the object returned earlier by `CreateZoomVideoSDKObj()`.

```cpp
while (running) {
    std::this_thread::sleep_for(std::chrono::milliseconds(100));
}

sdk->leaveSession(false);
sdk->cleanup();
DestroyZoomVideoSDKObj();
```